# Risk register: planned changes to Claude Managed Agents clusters

This register covers self-hosted Claude Managed Agents installs on Google Kubernetes Engine (GKE) and Azure Kubernetes Service (AKS). Each session keeps its files in a `/workspace` volume, which the dispatcher frees.

**R1. GKE upgrades a cluster that runs release 0.16.0.**
The change is irreversible, as GKE can't take a cluster back to an earlier minor version. *Mitigation:* remain on GKE 1.35 and hold automatic upgrades.

**R2. An upgrade hold expires too soon.**
This concerns a new install of the latest release on a cluster older than 1.36.3-gke.1767000. *Mitigation:* hold upgrades, install, and finish migrating the sandboxes while the hold lasts.

**R3. Disabling LocalDNS interrupts agents on AKS.**
LocalDNS is a DNS proxy on each node. Updating an existing pool reimages its nodes, so running commands stop, while `/workspace` files stay. *Mitigation:* update a pool when the release archive's test shows LocalDNS on. The file is Microsoft's LocalDNS configuration template with the top-level `mode` set to `Disabled`, and new pools receive the same flag in `az aks nodepool add`.

```bash
az aks nodepool update --resource-group my-group --cluster-name my-cluster --name mypool \
  --localdns-config ./localdns.json
```

**R4. Setting `dispatcher.retentionDays` deletes files right away.**
The value lets the dispatcher delete a volume after its sandbox has been stopped that many days. Stopped days from before the change are included, so deletion can start within about 5 minutes. The opposite risk exists as well, since a volume can be kept longer. *Mitigation:* review long-stopped sessions first, and archive any session whose files must go.

**R5. A release upgrade destroys leftover volumes.**
Certain earlier releases keep deleted sessions' volumes, and upgrading from them deletes those volumes for good. *Mitigation:* copy out needed files first.